**Incident note: a CI runner that carried two credentials**

*Setting.* A platform team scheduled a Ruby SDK job to register a Google Cloud Storage bucket as customer-owned storage for Enterprise Frontier Safeguards (EFS). EFS is in beta. Customer-owned storage keeps a workspace's Sealed Safety Data in a bucket in the customer's own cloud account, and the job used the Admin API to set it up.

*What was found.* The runner exported `ANTHROPIC_API_KEY` for every job, because other jobs used it. The storage job added `ANTHROPIC_AUTH_TOKEN` on top. With both variables present, the Ruby SDK sends the API key, so the token never left the machine. The `ant` CLI and the other Anthropic SDKs make the same choice.

*Why it mattered.* Each Admin API request in this setup needs an access token with the `org:admin` scope, and the account that owns the token must have the admin role. The requirement doesn't change with the client: cURL, the CLI and every SDK need the same token.

*Fix.* The job now clears the key before it starts:

```bash
unset ANTHROPIC_API_KEY
export ANTHROPIC_AUTH_TOKEN="<org:admin access token>"
```

Once the key is gone, the SDK takes the token from `ANTHROPIC_AUTH_TOKEN`. That variable serves the `ant` CLI and the SDKs for Python, TypeScript, C#, Go, Java, PHP, Ruby and Rust alike.

*Follow-up.* The job also logs the full text of any SDK error. When the Admin API refuses a request, the Ruby SDK call fails with an error whose text contains the entire response body, and `error.details.error_code` is the field to read in it.